**Q: Is Claude Tag in a channel just for chatting and summarizing, or can it do actual work in our systems?**

It can do the work, provided the right tools are connected to the channel. These links to team tools are called connections, and they let Claude go straight from the discussion to the task. Some examples by team:

- **Sales:** Claude pulls the account from the CRM ahead of a call.
- **Data:** Claude runs the warehouse query that answers the question raised in the thread.
- **Support:** Claude drafts the reply on a support ticket.
- **Engineering:** Claude opens the pull request for the fix the team just agreed on.

Each of these depends on that tool being connected, which is handled by whoever manages Claude Tag for the channel.